**Decision guide: which rate does quote-build use?**

In the Claude for Manufacturing plugin, the `quote-build` skill needs labor, burden and margin rates to price a make-to-order job. It tells Claude to resolve them in a fixed order, never to ask for them during a run and never to invent them.

Stored rates are located at the start. From the task's own folder, without changing directory into the plugin, Claude runs the shared script below, completes its `setup_page_first` step, and reads the plant profile at `profile_path` and any rate at `rates_path`.

```
python3 -I <this skill's folder>/../../shared/scripts/plant_setup.py find
```

**Is `MFG_LABOR_RATE`, `MFG_BURDEN_RATE` or `MFG_MARGIN_RULES` set?** The variable wins. It is checked by name and never printed. A stored value for the same rate is never printed anywhere either and is only named as also held.

**If not, is a confirmed rate on file?** Claude looks in the `## Plant rates` file at `rates_path`, or under `### Commercial rates` in an older profile, and prices on a confirmed rate with no label.

**Is only a placeholder there?** Claude prices on the placeholder and labels it.

**Is there nothing?** The lines that the rate feeds are blocked and named, and the rest of the quote is still produced.

**Did someone type a rate into this run?** That number is not used. Claude says the rate is not on file, avoids repeating the figure, and offers the `onboarding` skill's "update our labour rate," which saves it with a name and date for every later quote.

The skill assembles two documents, and rates belong on only one of them, the internal cost-basis sheet. The customer-facing quote carries no hours, ranges, rates, paths or basis labels.